The `rubric` field is required on a `user.define_outcome` event in Claude Managed Agents (beta). It holds Markdown criteria that a grader uses to score the agent's work. A developer who has no rubric yet can derive one from an example: give Claude an artifact that is known to be good, have Claude analyze it, and turn that analysis into the rubric's criteria.